# The Type System of the Anthropic Java SDK

Every call to the Claude API through the Anthropic Java SDK follows one pattern. The application builds an instance of a `Params` class and hands it to the matching client method. When the API answers, the SDK deserializes the response into an instance of a Java class. For the Messages API, the input to `client.messages().create(...)` is a `MessageCreateParams` and the output is a `Message`.

```java
import com.anthropic.client.AnthropicClient;
import com.anthropic.client.okhttp.AnthropicOkHttpClient;
import com.anthropic.models.messages.Message;
import com.anthropic.models.messages.MessageCreateParams;
import com.anthropic.models.messages.Model;

AnthropicClient client = AnthropicOkHttpClient.builder()
    .fromEnv()
    .build();

MessageCreateParams params = MessageCreateParams.builder()
    .maxTokens(1024L)
    .addUserMessage("Hello, Claude")
    .model(Model.CLAUDE_OPUS_5_6)
    .build();

Message message = client.messages().create(params);
```

Neither the request nor the response exposes setters, because these objects are immutable. How an instance comes into being depends on which of three kinds of class it belongs to.

**Classes with builders.** Most request and response classes offer a builder, which collects values until `build()` produces the object. They also offer `toBuilder()`, which turns an existing instance back into a builder so that a changed copy can be made.

**Unions.** A union class has no builder and no `toBuilder()`. Its static methods create instances, and `ContentBlockParam.ofText()` is one such method.

**Enum-like classes.** These classes name known values as constants, and they also lack both a builder and `toBuilder()`. `Model` is an example, and the code above picks its constant `Model.CLAUDE_OPUS_5_6`. When a value has no constant, the class's `of()` method supplies it.

A developer who looks for a builder on `ContentBlockParam` or `Model` will therefore find none, while `MessageCreateParams.builder()` is the normal starting point for a Messages request.